Three refreshes later, the notice is still there, and the platform engineer at a home-cleaning marketplace wants something useful to do next.

For the message "This attestation may have a comment that couldn't be loaded." on the Security posture page in claude.ai, a failed reload does not lift the warning against clearing. Clearing an attestation, the value saved on a control, might not end the message and irreversibly deletes any comment on it. The next step is to contact the Anthropic account team.

One quick check helps: she asks another member who can attest whether that member gets the message too. It helps tell the causes apart. When the page failed to load comments for her, a colleague might open it without the message. When one stored comment cannot load, every member gets the message, because the organization's comments load together.